**Decision guide: Google Slides alone, or Google Slides with Google Drive?**

Claude's Google Slides plugin, offered in the Claude marketplace, gives Claude the ability to read a user's presentations, edit them, and add slides to them. Whether a user also needs Google Drive connected depends on how the task begins. Two questions settle it.

*Is there an existing presentation, and does the user have its link?* If so, the Google Slides plugin covers the job, because Claude works on presentations that the user links to. The plugin's listing names four situations in which it is useful, and each one starts from a deck that already exists:

- Notes need to become slides in an existing deck.
- An outdated presentation needs refreshing.
- The narrative of a deck needs tightening before a meeting.
- Someone has shared slides, and the user wants them reviewed.

*Does the user want Claude to locate a presentation by name, or to start a new one?* Then Google Drive should be connected as well. Searching for a deck by its name and creating a presentation are the two tasks for which the listing directs users to add the Google Drive connection.

A quick test follows from these rules. A user who can paste a link to the deck can work with the Google Slides plugin by itself. A user who remembers only what the deck was called, or who has no deck yet, adds Google Drive alongside it.